Sam is building a research dashboard and wants a sidebar listing every document link that the agent's search tool returned. His first idea was to scrape URLs out of Claude's final answer.

The Claude Agent SDK lets the application get these links from the tool result instead. When a custom tool returns `resource_link` blocks in its `content` array, where to look depends on the SDK language:

- **TypeScript:** the user message has a `tool_use_result` field, and its `resourceLinks` array holds the links.
- **Python:** for a handler defined with the `@tool` decorator, the links are read from the tool result's text blocks.

Claude itself gets each link as a text block with the name, URI, and description. Sam's dashboard is written in TypeScript, so he fills the sidebar from `resourceLinks`.